Standalone feature reports or basic reports in the Zoom Probe SDK are the reason to create a `Reporter`, and an app that doesn't need them can leave it out:

```js
const reporter = new Reporter()
```

Initialization itself is done by creating a `Prober`:

```js
const prober = new Prober()
```

Both lines appear under the initialize step in the probe-sdk skill of the partner-built Zoom plugin for Claude, where only `Reporter` is marked optional.